Opening, viewing, changing, archiving and leaving a matter each have a subcommand in the regulatory-legal plugin of Anthropic's claude-for-legal repository. To open one, a user runs `new <slug>`, answers a short intake and gets a `matter.md` file. To see every matter in a table with status and active flag, the user runs `list`. Making a matter the active one takes `switch <slug>`, and archiving it takes `close <slug>`. Working at practice level only, with no matter attached, takes `none`. The slug is the matter's short name, and all five follow the command `/regulatory-legal:matter-workspace`.